The place for `accumulate()` in the Claude API Rust SDK is between `create_stream(params)` and `.await`. Called there, it makes the stream build the final message in addition to delivering its events. The final message is the complete response, including its usage figures.

```rust
let mut stream = client.messages().create_stream(params).accumulate().await?;
let message = stream.final_message().await?;
```

The first line awaits the request only after `accumulate()` has been chained on. The second line collects the message that the stream built, through `final_message()`.